A tool that answers many questions about one long manual sends the same manual text to Claude again and again. Caching that content and reusing it was stated to cut latency by as much as 80 percent and costs by as much as 90 percent. The Claude API feature behind those figures, usable without a beta header from December 17, 2024, is prompt caching.